A finance lead at a game studio wants one list of everyone in the company's Console organization who is either an admin or holds the billing role. Dario, the developer helping her, has been making two requests and merging the results.

One request is enough. The Claude API's List Users endpoint, `GET /v1/organizations/users`, has a `roles[]` query parameter that keeps users whose `role` equals one of the supplied values. The parameter can be repeated, and the values are OR'ed, so a member matching any of them is returned:

```bash
curl -G https://api.anthropic.com/v1/organizations/users \
    -d 'roles[]=admin' \
    -d 'roles[]=billing' \
    -H 'anthropic-version: 2026-10-21' \
    -H "Authorization: Bearer $ANTHROPIC_API_KEY"
```

These two values work for Console and API organizations. Claude Enterprise organizations accept a different set: `user`, `owner`, `primary_owner`, `membership_admin` and `managed`.